Tomás leads a team whose pull requests already go through Code Review, which runs on pull requests. He wonders whether adding another security check inside Claude Code sessions would only duplicate it. He also hopes something could sweep the ten-year-old modules nobody has touched lately.

The security-guidance plugin for Claude Code is the in-session companion to Code Review, and the two cover different moments. The plugin works while Claude is writing code, so it reduces how many issues reach the pull request. Code Review then catches the issues that do arrive there. Running both is not redundant.

His second hope needs a different tool. The security-guidance plugin reviews the changes Claude is writing during a session. It does not scan code that already exists in the repository, so the old untouched modules fall outside its job.